**Q: Does the Invoices & Payments for GoHighLevel plugin blast the same reminder text to every late payer?**

No. The plugin's `remind-about-invoices` skill writes a payment reminder for each late invoice, and it matches that reminder to two things: how late the invoice is and what the customer already said. Two customers with different delays or different earlier replies can therefore get differently worded messages. Sending also waits for approval. Once approved, the reminder goes out from GoHighLevel by SMS or email. The skill belongs to the MakeBox plugin Invoices & Payments for GoHighLevel, listed in the Claude plugin marketplace.